**Q: Our analysts aren't customers, so EFS can't cover them, correct?**

We sell a product built on Claude and offer Enterprise Frontier Safeguards to the people who buy it. I assumed employee prompts were out of scope.

**A:** Employee use can be covered too. A company that offers Enterprise Frontier Safeguards (EFS) to its customers can have an *internal organization*: a separate organization for its own staff's use of Claude, such as the daily work of engineers and analysts. That organization can get EFS under the same EFS terms.

This route is meant for companies that serve Claude to customers. A company with no such customers follows the standard EFS setup on Claude Platform instead. EFS is in beta.